LZ Virtual Mail is a listing on the Claude Marketplace for LegalZoom Virtual Mail, a service that digitizes business and personal postal mail. Its tagline reads "Manage your physical mail from anywhere." According to the listing, LZ Virtual Mail lets users find, understand and manage their digitized mail directly in Claude. A LegalZoom Virtual Mail account is required to use it.